**What the `create-mcp-app` skill contains**

The `create-mcp-app` skill holds three kinds of material: architecture guidance, best practices, and working examples. A skill is a folder of instructions and resources that an AI coding agent loads when relevant. With this one, the agent draws on all three kinds of material to generate an MCP App project, meaning an interactive UI application for the Model Context Protocol (MCP).